# Incident review (illustrative): a late axt-verify upgrade and a bad rollback

`axt-verify` is Anthropic's open-source Go verifier for the Access Transparency transparency log (beta). It rebuilds each event's *leaf*, the log entry whose first byte names a leaf version, and checks it against the log. This invented scenario shows two avoidable mistakes.

**What happened.** A team ran a release older than `v0.2.0` on a schedule. Their log began writing version `0x02`, and each run exited with status `1`, flagging every `0x02` event, including those lacking the optional `user_profile_id` field. Leaves of version `0x01` kept verifying. An engineer installed the newest release on the same `--state` file; the failures cleared, and the append-only check resumed where the previous run had ended. Later, someone redeployed the old binary against that file, and it reported every event that had been waiting for a checkpoint as a verification failure.

**Cause 1: waiting to upgrade.** A release rebuilds only the versions defined when it shipped. All releases rebuild `0x01`; `0x02` takes `v0.2.0` or later. The log may start a new version at any time after a release supporting it is published.

**Cause 2: sharing state backwards.** A state file saved by a newer release must never go to an earlier one.

**Changes adopted.**

1. Check `axt-verify version`, and install a release for a new leaf version as soon as it is published. Upgrading early is safe because newer releases still rebuild earlier versions.
2. Copy the state file before the newer release first runs, and give an earlier release only that copy.
3. Upgrade with the original install line, leaving `--org`, `--state` and the schedule unchanged:

```bash
go install github.com/anthropics/axt-verify/cmd/axt-verify@latest
```